After an infrastructure engineer changes where an Office add-in is served from, the help desk fills up with reports that past AI conversations and uploaded skills have vanished. Staff believe that everything was deleted.

With Claude for M365, this is the effect of an address change. Office opens the add-in in an embedded browser, which hands out storage by scheme, host, and port. Serving the add-in from a different host, from a different port, or over `http` instead of `https` gives it a new, empty store to read and write.

The previous store still exists on each device, but nothing reads it. The engineer should compare the manifest's `<SourceLocation>` URL with the standard address, `https://pivot.claude.ai`, checking those three parts. A changed query string, add-in ID, version, or display name would not have caused the empty store.